**Post-incident review: a spending limit that never touched the advisor**

*What happened.* A team ran a research agent on the Claude Messages API with Claude Sonnet 5.6 as the executor, the model that does the task, and Claude Opus 5.6 as the advisor, the stronger model it consults through the beta advisor tool (header `advisor-tool-2026-03-01`). To limit spending, they lowered the request's top-level `max_tokens`. The advisor's responses stayed as long as before.

*Cause.* The top-level `max_tokens` places no bound on what the advisor writes, and advisor output is the largest driver of the advisor's cost. The team had adjusted a setting that does not reach that expense.

*Fix.* The advisor has its own limit, set on the tool definition. In Python:

```python
tools = [
    {
        "type": "advisor_20260301",
        "name": "advisor",
        "model": "claude-opus-5-6",
        "max_tokens": 2048,
    }
]
```

This value covers the advisor's thinking and its text together. It is applied to every advisor call separately, so a request with three consults gives each of the three its own 2,048 tokens rather than splitting one pool among them.

*Why not a prompt?* The team considered asking the advisor to be brief. A prompt request biases the advisor toward short answers without the risk of cutting it off mid-thought, but it is only a soft request. They needed a guaranteed bound on cost, and `max_tokens` on the tool is a hard ceiling. The two methods can also be used together.

*Follow-up.* The agent now records `output_tokens` from each `advisor_message` entry in `usage.iterations`, which shows how near each call came to its cap.

*Scope.* This fix applies to the Messages API. Managed Agents sets `advisor` in the agent's `multiagent` block and has no `max_tokens` option there.